One model can be written several ways depending on where it is called. Claude Fable 5, for instance, is `global.anthropic.claude-fable-5` on Amazon Bedrock (bedrock-runtime) and `claude-fable-5` on Microsoft Foundry. Naming on Claude Platform also involves aliases and pinned snapshots, in addition to the model IDs themselves. For an explanation of how all three work, a developer turns to https://platform.claude.com/docs/en/about-claude/models/model-ids-and-versions, the page named "Model IDs and versioning."